**Q: Can I get Claude to plan a story before writing it? An example would help.**

Give it process steps, meaning an ordered list of things to do instead of jumping straight to writing. For a story about a hidden talent:

```
Write a short story about a character who discovers a hidden talent.

Steps:
1. Brainstorm three talents that would create dramatic tension
2. Pick the most interesting talent
3. Outline a pivotal scene that reveals the talent
4. Brainstorm supporting character types that could increase the impact
```

The first two steps have Claude weigh several talents before committing to one. The third plans the moment of discovery, and the fourth considers who else could strengthen the story. This approach suits any prompt where you want Claude to work systematically.